**Q: People were already writing proposals about MCP tool annotations, weren't they? I'm honestly curious why a whole group had to be set up on top of that.**

The number of separate proposals was the reason. When the MCP Tool Annotations Interest Group was chartered on 2026-04-20, six independent SEPs (the proposals through which the Model Context Protocol specification gets changed) were suggesting changes to annotations. Each of the six addressed a real problem, but they lacked a coherent view that cut across all of them. A dedicated group can supply that view: it collects use cases from server and client authors, weighs existing annotations against proposed ones, and recommends how the pieces should fit together and which should come first.